`client.beta.sessions.create()` in the Python SDK starts a Claude Managed Agents session, a stateful interaction with a pre-created agent inside an environment. Its `agent` argument decides which agent version runs. A string ID selects the latest version, while a dictionary of type `agent` with an integer `version` pins the session to that version.

```python
# Latest version
latest = client.beta.sessions.create(
    agent=agent.id,
    environment_id=environment_id,
)

# Pinned version
pinned = client.beta.sessions.create(
    agent={"type": "agent", "id": agent.id, "version": agent.version},
    environment_id=environment_id,
)
```